# Worked example: an accounts payable accrual with the journal-entry skill

Suppose a company received services in December 2024 and had no invoice for them by month end. In the journal-entry skill of Anthropic's finance plugin (GitHub repository anthropics/knowledge-work-plugins), this is an accounts payable accrual, type `ap-accrual`, which covers goods or services received but not invoiced by period end.

The skill tells Claude to calculate the amount from purchase order (PO) receipts, contracts or estimates. The debit goes to an expense account, or to an asset account if the item is capitalizable, and the credit goes to accrued liabilities. The entry is then laid out in the skill's standard format:

```
Journal Entry: [Type] — [Period]
Prepared by: [User]
Date: [Period end date]

| Line | Account Code | Account Name | Debit | Credit | Department | Memo |
|---|---|---|---|---|---|---|
| 1 | XXXX | [Name] | X,XXX | | [Dept] | [Detail] |
| 2 | XXXX | [Name] | | X,XXX | [Dept] | [Detail] |
| | | **Total** | X,XXX | X,XXX | | |

Supporting Detail:
- [Calculation basis and assumptions]
- [Reference to supporting schedule or documentation]

Reversal: [Yes/No — if yes, specify reversal date]
```

Here line 1 would hold the expense debit and line 2 the accrued liabilities credit. The skill's review checklist says accruals should auto-reverse, so the reversal line would read yes and give a date.

The same checklist asks whether the treatment matches prior periods, whether supporting documentation is referenced or attached, whether the entry is within the user's approval authority, and whether any amount is unusual or out of pattern and needs investigation.

The skill states that it does not provide financial advice and that qualified financial professionals should review all entries before posting.